Omar organises a meetup and plans to hand one API key to everyone in the room. They will all build the same incident-response agent, and he wonders how one person's work stays separate from another's.

The "Ship Your First Managed Agent" workshop on Claude Managed Agents (anthropics/cwc-workshops) anticipates this. Its CLAUDE.md tells Claude Code to create cloud resources only through `state.sync(...)`, with two further requirements:

- `state.name(...)` goes in every `name=` argument.
- `state.owner()` goes in every `metadata=` argument.

The stated reason is that "A whole room may share one API key, and this is what keeps people's resources apart." The file `state.py` is one of the workshop's fixed files, which Claude Code is told not to edit. When Omar reads a participant's `agent.py`, he should find no resource created outside `state.sync(...)` and no name or metadata missing those calls.